Mei-Ling is migrating a folder of design notes into a Claude API memory store (beta), where each text document, called a memory, has a `path`. Her script reuses file names straight from disk, producing values like `notes.md`, `/brand//logo.md`, `/brand/../old.md` and `/brand/color guide.md`.

None of these is valid for the Create a Memory endpoint. A memory path has to begin with `/` and contain between 1 and 20 segments, the pieces between slashes. No segment may be empty, and none may be `.` or `..`. The whole path is at least 2 long and at most 1,024 bytes, and it matches this pattern:

```
^(/[^/ ]+)+$
```

So `notes.md` lacks the leading slash, `/brand//logo.md` has an empty segment, `/brand/../old.md` uses `..`, and the space in `color guide.md` fails the pattern. She rewrites them as `/notes.md`, `/brand/logo.md`, `/old.md` and `/brand/color-guide.md`.